Ask Aya is an AI support tool that the National Domestic Workers Alliance (NDWA) built on Claude. Domestic workers can use it for help in English or Spanish at any hour, and it includes a built-in handoff to a trusted human expert for high-stakes questions. Anthropic's case study about the tool lists NDWA as a small organization in North America, names Claude for Nonprofits as the product it uses, and files the story under Beneficial Deployments.